`budget` and `vault_ids` are fields of the deployment object that the Claude Managed Agents beta endpoint `POST /v1/deployments` returns. The optional `budget` is a spend ceiling stamped onto each session created from the deployment, and it is absent when no budget is set. Its amount is a string in cents, so "500" is $5. `vault_ids` is an array of the IDs of the vaults that supply stored credentials to those same sessions.